ZoomInfo's connector for Claude supports lead generation and the building of targeted prospect and account lists, according to its Claude marketplace listing. It also enriches contacts and companies, meaning it adds data to them, with 300+ data points. ZoomInfo says these include verified work emails, direct dials, firmographics, technographics and org structure.